**Which Claude Compliance API endpoint returns an attachment's content?**

`GET /v1/compliance/apps/projects/{project_id}/attachments` describes a project's attachments and gives their IDs. Retrieving the content takes a second call, and the `type` field of each entry decides which one.

| `type` | Kind of attachment | Endpoint for content | What comes back |
|---|---|---|---|
| `"project_file"` | Binary file (`ProjectFile`) | `GET /v1/compliance/apps/chats/files/{claude_file_id}/content` | Raw binary content |
| `"project_doc"` | Plain text document (`ProjectDoc`) | `GET /v1/compliance/apps/projects/documents/{claude_proj_doc_id}` | Text content |

The paths differ more than one might expect. A file attached to a project is downloaded under `chats/files`, while a project document is fetched under `projects/documents`.

**If the entry is a `ProjectDoc`:** besides `type`, it has an `id` like `claude_proj_doc_abcd`, a `created_at`, a `filename` like `document.txt`, a `mime_type` and an `updated_at`. The MIME type is always `text/plain`. The last-modified field `updated_at` is reserved for future use and is currently always null.

**If the entry is a `ProjectFile` and you need its size, checksum or format:** the listing's `size_bytes`, `md5` (a lowercase hex MD5) and `mime_type` describe the file's preferred downloadable variant, but only when those values were recorded. Otherwise `md5` and `size_bytes` are null and `mime_type` falls back to `application/octet-stream`. When the value must be authoritative, call the per-file `/metadata` endpoint.